**Q: We're a Claude Enterprise organization and would love to script our Claude Tag setup in Ruby. Does the Anthropic Ruby SDK cover it, including setting a Bundle's instructions?**

It does. Version 2.3.0 of the Anthropic Ruby SDK (2026-10-23) added Claude Tag endpoints for Claude Enterprise organizations. Version 2.8.0 (2026-11-10) added `reply_mode` to Claude Tag Slack channel settings and put Claude Tag metrics into the analytics summaries and users reports.

For instructions, you need version 2.9.0 (2026-11-16). It added Update Bundle, which sets a Claude Tag Bundle's instructions, and it began returning those instructions on the Bundle object.